**Q: Our admin replaced the standard Claude for M365 manifest with the custom third-party one, and my list of past chats looks completely different. Did the swap wipe my storage?**

The swap wiped nothing. Both manifests load Claude for M365 from `https://pivot.claude.ai`, so they share the same browser storage on your device, and that storage is intact.

What changed is who the add-in considers you to be. Chat history is scoped to one user, one organization, and one Office app. Going from the standard manifest to the custom third-party manifest changes the connection mode, and a change of connection mode is an identity change, so the history list differs. Swapping in the other direction, from the third-party manifest to the standard one, has the same effect.